**Worked example: an unconnected Xero ledger and an empty Stripe response**

Suppose an owner keeps the books in Xero, has not connected it, and has connected Stripe. The month-end-prep skill in Anthropic's Small Business plugin tells Claude how to proceed.

**The ledger.** Claude asks for two Xero exports: the Profit and Loss report, and the Account Transactions report with all accounts selected. It also asks for the unreconciled line count from the bank reconciliation screen, because no export carries that number. Had the unconnected ledger been NetSuite or MYOB, the request would be the month's P&L and transaction detail as two exports, and MYOB would need a bank statement too, as it holds no bank balances.

**The processor.** Stripe returns zero payouts for the month. The skill treats this as a data gap, not a clean zero. Claude says the connector returned nothing and asks for a settlement CSV, the same file it would request if no processor were connected. The CSV must have the fee column and not just the gross amount, or the net-to-net match can't be done. The gap is named in the report, and nothing is reconciled against an empty set.

**The pause.** At Step 6 Claude stops for owner sign-off before producing outputs. Unresolved flags have to be acknowledged or explicitly skipped.

**The page.** Under the default output preference, the close appears as an HTML page. Revenue, gross margin percent and net income are stat tiles showing month-over-month change, reconciliation results form a table, and the P&L narrative and open-items checklist have a panel each. An unresolved settlement gap or duplicate gets a critical status pill, a missing receipt or uncategorized item gets warn, and a reconciled item gets good. Per-person pay, SSNs and bank numbers are not reproduced in the package beyond the journal totals.